**A 404 while sending a tool result on a message thread**

Error handling for async tools in the Claude Messages API has to cover more than status 400 when the conversation runs on a message thread. Invalid requests generally come back as a 400 `invalid_request_error` before Claude is called, but on a thread a request that sends a tool result can also fail with status 404. That error is named `thread_not_found`.